Thousands of hotels in more than 95 countries is the range that one Claude marketplace listing says its users can explore from within Claude. The listing belongs to the Wyndham Hotels and Resorts plugin, and it names three kinds of travel as examples of what the plugin helps plan: family vacations, business stays and road trips.